**Code review: a round script for `/claude-api hillclimb`**

This script closes out one round of hill-climbing, the claude-api skill's loop of changing a Claude-powered app, rerunning a fixed eval and comparing scores. `run_eval.sh` is the team's own eval runner, and `SKILL_DIR` holds the skill's base directory.

```bash
FLOW=.claude/hillclimb/ticket-triage/
./run_eval.sh &
node "$SKILL_DIR/shared/evals/report/build-report.mjs" "$FLOW"
```

**Comment 1: race with the runner.** The builder starts while the runner is still appending, so the new variant's row is scored from however many cases have landed. The full viewer would badge it as a partial `N/M cases` run. The lite report would just show a smaller case count. Publish neither, and build after the runner exits.

**Comment 2: hard-coded builder.** `build-report.mjs`, the full viewer, is the right choice when it is on disk. Otherwise use `build-report-lite.mjs`. Both paths are relative to the skill's base directory, and either `node` or `bun` runs them.

**Comment 3: no export step.** The pull request description proposes adding one. Skip it: the builder reads the `summary.json`, `results.jsonl`, `traces/` and `change.*` files that the round has already written.

**Comment 4: trace lint.** With the full viewer only, `--check` flags the common trace-format mistakes and renders nothing.

Suggested revision:

```bash
FLOW=.claude/hillclimb/ticket-triage/
DIR="$SKILL_DIR/shared/evals/report"
./run_eval.sh &
wait $!
if [ -f "$DIR/build-report.mjs" ]; then
  node "$DIR/build-report.mjs" "$FLOW" --check
  node "$DIR/build-report.mjs" "$FLOW"
else
  node "$DIR/build-report-lite.mjs" "$FLOW"
fi
```